Before the winter season, a ski resort operator's developer lists the buttons for an internal admin panel: add a Claude add-on, ship an update, roll back, retire one, open it to the lift crews only. He expects to request a separate permission per button.

The Plugins API, available to Claude Enterprise organizations only (not Claude Console organizations or those with HIPAA readiness enabled), groups these changes under one scope. An Enterprise Admin API key with `write:plugins` can:

* create a plugin (a package that extends Claude for members)
* create a version
* change the served version
* delete a plugin
* set and remove installation settings, which control who can use a plugin
* set a marketplace's default installation setting

That scope does not grant reads, so a panel that also displays plugins needs a read scope such as `read:plugins`.